**Staging runs on Docker Compose and production on Kubernetes. Can I use one procedure to add CPU and RAM for dynamic workflows in both?**

The target is the same, but the procedure differs by deployment type. For self-hosted Claude Managed Agents on Kubernetes, the sizing goes in the server values file: set `requests.cpu` and `limits.memory` under `server.resources`. On Docker Compose, you size the host itself.

In either environment, the recommendation is 4 vCPUs and 8 GiB of memory per server, plus 1 GiB if you use the Files API. It applies when dynamic workflow runs (beta), where an agent-written script starts many agents, often approach the 128 workflow agents that a server runs at once with the default `scheduler.max_concurrent_turns`.